The API key option of `AnthropicBedrock` accepts an Amazon Bedrock bearer token, which replaces AWS credentials on the `bedrock-runtime` endpoint. The Anthropic Python SDK spells the option `api_key`, and the TypeScript SDK spells it `apiKey`. Messages are then created with the usual `client.messages.create`, for example with `us.anthropic.claude-opus-4-6-v1`. That model needs an SDK from before API version `2026-10-21`: `pip install -U "anthropic[bedrock]<2"` or `npm install @anthropic-ai/bedrock-sdk@0`.

```python
from anthropic import AnthropicBedrock

client = AnthropicBedrock(api_key="your-bearer-token", aws_region="us-west-2")
```

```typescript
import AnthropicBedrock from "@anthropic-ai/bedrock-sdk";

const client = new AnthropicBedrock({
  apiKey: "your-bearer-token",
  awsRegion: "us-west-2"
});
```